**Buffered inline comments in Claude Code Action**

A buffered inline comment is one that Claude Code Action holds back because the call to `mcp__github_inline_comment__create_inline_comment` omitted `confirmed: true`. After the session ends, the held comments are classified. Real review comments are posted to the pull request, and test or probe comments are filtered out. Buffering has a failure case: if the run is cancelled, times out or crashes before that point, the buffered comments are not posted.